competitive-patent-analysis is one of the skills in the Patsnap IP Plugin, made by Patsnap for the Claude plugin marketplace. It is meant for analyzing a single company's strongest technology directions and its representative patents. The skill's instructions tell Claude to confirm the company and its subsidiaries, and to verify patent families where the data permits it.